**I know the Python loop for Claude sessions, but I assumed Java, C#, PHP and Ruby users have to page by hand. True?**

No. Those SDKs, and TypeScript, all auto-paginate the session list for Claude Managed Agents (the Sessions API is in beta), following the `next_page` cursor on your behalf. Only the spelling differs:

```
TypeScript: for await (const session of client.beta.sessions.list())
Java:       client.beta().sessions().list().autoPager()
C#:         (await client.Beta.Sessions.List()).Paginate()
PHP:        $client->beta->sessions->list()->pagingEachItem()
Ruby:       client.beta.sessions.list.auto_paging_each
```

Every one of these travels forward only. Hand-written paging is still needed for going back a page, which you do by reading `prev_page` from a response and passing it as `page`.